Planning a wedding takes an event assistant through venues, caterers, florists and bands, with a tool call for nearly every question. The Java developer behind it has been deleting the oldest messages by hand to keep the conversation manageable, and he would like the platform to condense the history instead.

His agent runs on the Claude SDK tool runner (beta), the helper that automates the tool-calling loop, and the runner supports compaction. The fitting form here is server-side compaction, which takes two pieces: the beta `compact-2026-01-12`, and a `compact_20260112` edit inside `context_management`. The beta name uses hyphens and the edit name uses an underscore.

A different beta, `compact-2026-09-04`, serves the methods that compact at a moment the developer chooses, `compact_before_next_turn()` and `compactBeforeNextTurn()`. For server-side compaction he uses `compact-2026-01-12`.